The comparison of candidate Claude models for a latency change uses two numbers, both taken on an eval, a set of scored test tasks. The main one is seconds per completed task. Reported beside it is output tokens per task, which shows how much each model wrote along the way. Judging on whole tasks matters on the Claude API because a model's time to first token or output speed does not by itself determine when the task ends.